Letting a Model Context Protocol (MCP) client discover a tool's return type before it generates code is one goal under community discussion. Another is making the selection and routing of results explicit, so that neither depends on the format of the result. These two goals belong to a single work item, tool result shape, in the scope of the MCP Core Primitives Working Group.